**Which request options clash with a `max_tokens: 0` keep-alive on Claude Fable 5.2?**

*Before I build this: I'm re-sending the last request with zero output to refresh the prompt cache timer. What gets rejected?*

A keep-alive faces the same rejected combinations as cache pre-warming. On Claude Fable 5.2, Claude Fable 5.1, Claude Mythos 5.2 and Claude Mythos 5.1, three of them can come up:

- `stream: true`
- structured outputs (`output_config.format`)
- a request inside Message Batches

Forced `tool_choice` and `thinking.type: "enabled"` need no separate handling, because those already return 400 errors on these models and so can't be in a working request you are re-sending. Streaming can simply be turned off for the keep-alive. For structured outputs or Batches, use the 1-hour cache TTL.